**`runner.until_done()` at the end of a Python MCP tool session**

`until_done()` is awaited on the runner returned by `client.beta.messages.tool_runner()` in Anthropic's Python SDK, and it yields the final message. With a local Model Context Protocol (MCP) server over stdio, that call comes last. Before it, the code opens `stdio_client` and `ClientSession`, initializes the session, lists the tools, and converts each with `async_mcp_tool`. The client is an `AsyncAnthropic()` instance.

```python
from anthropic.lib.tools.mcp import async_mcp_tool
from mcp import ClientSession
from mcp.client.stdio import StdioServerParameters, stdio_client

client = AsyncAnthropic()


async def main() -> None:
    server_params = StdioServerParameters(command="mcp-server")
    async with stdio_client(server_params) as (read, write):
        async with ClientSession(read, write) as mcp_client:
            await mcp_client.initialize()
            tools_result = await mcp_client.list_tools()
            runner = client.beta.messages.tool_runner(
                model="claude-opus-5-6",
                max_tokens=1024,
                messages=[
                    {"role": "user", "content": "What tools do you have available?"},
                ],
                tools=[async_mcp_tool(tool, mcp_client) for tool in tools_result.tools],
            )
            final_message = await runner.until_done()
            print(final_message)


asyncio.run(main())
```